Carmen, a technical writer who uses Claude Code for documentation projects, changes a setting in the configuration menu, presses Escape to leave, and later finds that nothing was kept. On another try she presses Enter hoping to flip an option, and the menu closes.

She was running into the key behavior that Claude Code 2.1.72 introduced on March 10, 2026. In the `/config` menu, the three keys took on these roles:

- Space toggles a setting.
- Enter saves the changes and closes the menu.
- Escape cancels the changes.

To change an option and keep it, Carmen opens `/config`, moves to the setting, presses Space and finishes with Enter. Escape is the key for backing out when she decides against her edits.